A hard-coded array in a car dealership group's support bot names the connectors that staff can't ask for in Claude Enterprise. Nobody updates it, so the bot gives stale answers.

The Admin API's Connectors API can replace the array. `GET /v1/organizations/connector_request_blocks` returns the connectors that the organization has blocked from requests. `GET /v1/organizations/connector_request_blocks/{directory_connector_id}` looks up one, where the ID is the `directory_connector.id` of a request or block, not a connector's `id`.

```bash
curl --fail-with-body -sS \
  "https://api.anthropic.com/v1/organizations/connector_request_blocks" \
  -H "x-api-key: $ANTHROPIC_COMPLIANCE_ACCESS_KEY" \
  -H "anthropic-version: 2026-10-21" \
  -H "anthropic-beta: ce-connectors-2026-09-16"
```

The bot's Compliance Access Key needs `read:compliance_org_data`, and the Compliance API must be on. That key reads blocks but can't set or remove them. The Connectors API is in beta for Claude Enterprise, returns 404 Not Found without the `anthropic-beta` header, and isn't available to organizations with HIPAA readiness enabled.